Before an identity provider can connect users to a managed MCP server with no click through **Auto-connect with your identity provider** (Claude Desktop 20.10192.0 or later), users must sign in to Claude Desktop itself with `scopes` that hold `openid`, `profile`, `email`, and `offline_access`. One route sends the organization's gateway the access token instead of the ID token, so the gateway must be made ready beforehand; that is `inferenceIdpOidc` with `bearerTokenType` set to `access_token`. The other route, which needs a `clientId` different from the `inferenceIdpOidc` one, is `bootstrapOidc`.